Rosa maintains the backend for a freight-booking company. She has a check to run against several hundred service files, and her single Claude Code conversation keeps filling up long before the list is finished.

Claude Code's dynamic workflows are made for this. A dynamic workflow is a JavaScript script that coordinates many subagents, the worker agents Claude spawns, while a runtime executes it in the background. It suits two kinds of job best: one too large for a single agent's context, and one where an identical step repeats over many items. Rosa's job is both.

She writes no script. She describes the task in a prompt that opens with words like "use a workflow to", and Claude writes the script and runs it. Workflows are available on all paid plans, with Anthropic API access, and on Amazon Bedrock, Google Cloud's Agent Platform and Microsoft Foundry. Pro users switch them on from the Dynamic workflows row in `/config`.